The settings page of a tabletop-game assistant shows each campaign's saved lore collection. Players need three buttons: view its details, edit them, and remove the collection once a campaign is abandoned. The developer needs to know which HTTP call belongs behind each button.

Each collection is a memory store in Claude Managed Agents (beta), meaning workspace-scoped persistent memory that survives across sessions. A single store has one URL, and the HTTP method selects the operation:

```
GET    /v1/memory_stores/{memory_store_id}
POST   /v1/memory_stores/{memory_store_id}
DELETE /v1/memory_stores/{memory_store_id}
```

`GET` is GetMemoryStore and returns the store's details for the view button. `POST` is UpdateMemoryStore, so the edit button sends a `POST` to the store's own path. `DELETE` is DeleteMemoryStore and serves the remove button. All three requests carry `anthropic-beta: agent-memory-2026-07-22`.